**Where Claude apps gateway gets its redirect URI**

Behind a load balancer, Claude apps gateway doesn't derive its outside address from `X-Forwarded-*` headers when it builds the identity provider `redirect_uri` or its discovery document. It relies on a single configured origin, which must be the external `https://` address, and any bind other than loopback makes that setting mandatory. In `gateway.yaml` it looks like this:

```yaml
listen:
  public_url: https://claude-gateway.internal.example.com
```

The field is `public_url`, under `listen`.